**Do I have to store my own flag for which sessions are async?**

*One team creates Claude Managed Agents sessions and my worker answers their tool calls. I was going to ask them to write an "is async" column to our database so I know how to behave. Necessary?*

No extra column is needed. Every session response includes `async_tools`, so your worker can read it from the session itself and see whether the value is `{"type": "enabled"}` or `{"type": "disabled"}`. The check matters because async tools, which let the agent keep working while calls run, change how a client must answer those calls.

One exception applies: a self-hosted Claude Managed Agents server omits the field from its responses, and reading it there throws an error in the Java, C# and PHP SDKs.